To let an agent in Claude Managed Agents use what a connected MCP server exposes, a developer grants access to that server, since access works on a per-server basis. The calls are then run by Anthropic's orchestration layer, and the developer's application does not execute them. The toolset through which this access is granted is `mcp_toolset`.